When code links in a review don't render correctly in GitHub, the things to check are an abbreviated commit SHA where the full SHA is required, missing `#L` notation, and a line range that is absent or lacks at least 1 line of context. A correct link matches this pattern exactly:

```
https://github.com/owner/repo/blob/[full-sha]/path/file.ext#L[start]-L[end]
```

The pattern and its three requirements are given under "Link formatting broken" in the README of Anthropic's Code Review Plugin, which provides the `/code-review` command for pull requests.